An airline-catering supplier upgrades Anthropic's SDKs across its services. The Python menu planner's per-tool agent settings carry over untouched, while the PHP ordering portal's need rewriting, and the tech lead wants to know why.

Both set up `agent_toolset_20260401`, the built-in toolset of Claude Managed Agents, whose `configs` array holds per-tool overrides. The typed SDKs model each entry as a member of a union discriminated by `type`, with eight members, one for each built-in tool. Examples are `BetaManagedAgentsWebFetchToolConfigParams` and its web search and bash counterparts.

In Python, TypeScript and Ruby, dicts and hashes containing just `name`, `enabled` and `permission_policy` are unchanged. In Go, Java, C# and PHP, `configs` is the union itself, so code written when all tools shared one config type must build each entry from its per-tool type. The portal's entry for `web_fetch` becomes:

```php
BetaManagedAgentsWebFetchToolConfigParams::with(enabled: false)
```